Missing events at the start of a Claude Managed Agents exchange can come from the order of calls. Anything that occurs before a session's stream opens is not delivered on that stream, so a program that sends its `user.message` and connects afterward may never see the earliest events there. The remedy is to connect before sending, an order known as the stream-first pattern. In Ruby, both calls are under the beta namespace `client.beta.sessions.events`.

```ruby
events_api = client.beta.sessions.events

stream = events_api.stream_events(session.id) # 1. open
events_api.send_(                             # 2. send
  session.id,
  events: [{type: "user.message", content: [{type: "text", text: "Review the auth module"}]}]
)
```